**Q: My handler for Managed Agents loops over `event_ids` whenever the session goes idle and runs each custom tool. Some tools are running twice. What's wrong?**

The same id can appear in more than one idle event. In the Claude API's Managed Agents beta, a `session.status_idle` event whose `stop_reason.type` is `requires_action` lists the events the agent is blocked on in `event_ids`. Several such events can list the same id. For example, resolving fewer than all of the blocking events re-emits `session.status_idle` with the remainder, so the unresolved ids show up again.

The client has to execute each call only once. Keep a record of the ids you have already started or finished, and skip any id from a later idle event that is in that record.